Halfway through a long morning briefing, a newsroom's digest builder gets a response that was cut short. Its `stop_reason` is `max_tokens`, and it includes a `server_tool_use` block whose `id` appears in no later block's `tool_use_id`, so the server tool call is unfinished. An archive search is still under way, and the developer must decide whether to keep the partial response in the history.

The archive search uses async tools on the Claude Messages API, where a slow custom call gets a `status: "running"` result first and its outcome, a late result, afterward. When a response has an unfinished server tool or MCP connector call and the `stop_reason` is neither `pause_turn` nor `tool_use`, the application leaves that response out of `messages`.

One side effect concerns prompt caching: after a response that is left out, a late result can invalidate the cache from the previous result on.